Two study partners have spotted a pair of same-shaped triangles in a figure and suspect that four of its points share a circle, but they can't prove it. The geometry moves in solver_heuristics.md, from Anthropic's math-olympiad plugin, address both observations.

Two directly similar triangles are related by a spiral similarity, which is a rotation plus a scaling about a fixed point. The advice is to find that point, since it often lies on a circle already in the figure.

For angle chasing, the file gives three tools. Cyclic quadrilaterals give equal angles. The tangent-chord angle equals the inscribed angle. Four points are concyclic (on one circle) if and only if opposite angles sum to π. The method is to chase angles around the figure until enough equalities force concyclicity.